An estate agent, Lucía, has her opening clip and its extracted audio. Now she wants a kitchen scene and a garden scene, each with new lines, spoken by the same narrator.

For segments 2 through N, the QuickDesign skill's voice-continuity workflow uses this QuickDesign CLI pattern:

```bash
quickdesign video generate \
  --provider seedance \
  --reference-image <same-or-different-image> \
  --reference-audio ~/path/to/seg1-audio.mp3 \
  -p "<scene + 'The person says: \"...\"' + no-music + no-subs + 9:16>" \
  --duration 12 --resolution 1080p --aspect-ratio 9:16 \
  --wait -o segN.mp4
```

The reference image may be the same as before or a different one. The prompt carries the scene, that segment's own quoted speech, and the no-music, no-subtitles and 9:16 instructions. Seedance 2.0 R2V (reference-to-video) generates native audio for each segment while matching the voice character of `seg1-audio.mp3`, so Lucía runs the command once per scene.